**Q: I thought `Global` keybindings in Claude Code always won, since they apply everywhere. But in agent view my shortcut does something else, and Ctrl+S no longer stashes. What's going on?**

Agent view has its own precedence rule. While it's open (you reach it with `claude agents`), Claude Code uses the `Agents` context's binding for any key that context binds. A `Chat` or `Global` binding on the same key is ignored.

Ctrl+S is a good example. In the `Chat` context it defaults to `chat:stash`, but the `Agents` context binds it to `agents:switchView`, so in agent view it switches session grouping between state and directory. The `Agents` context requires Claude Code v2.1.257 or later. Check whether your `Global` shortcut uses a key that `Agents` also binds.